**The Claude Platform OAuth revocation endpoint**

`https://auth.claude.com/v1/oauth/revoke` ends connections in Claude Platform OAuth (beta). A request includes the client authentication parameters and exactly one target. `connection_id`, an `ocon_` ID, ends that connection. `user_profile_id`, a `uprof_` ID, ends all of the app's connections on that user profile. `token`, an access or refresh token, ends its connection and all that connection's tokens; an access token approved under the deprecated `org:billing_attribution` scope ends only itself. `token_type_hint` is accepted and ignored.

```json
{
  "connection_id": "ocon_01HV9Z",
  "client_id": "<client ID>",
  "client_assertion_type": "urn:ietf:params:oauth:client-assertion-type:jwt-bearer",
  "client_assertion": "<JWT from the identity provider>"
}
```